**Curl packages in the Zoom plugin's Meeting SDK Linux reference**

The Meeting SDK Linux reference of the partner-built Zoom plugin (anthropics/knowledge-work-plugins) gives a curl package set for each distribution family. On Ubuntu 22/23 the set is labelled for curl-based JWT fetching and has four packages. On CentOS 8/9 it is labelled curl support and has two.

```bash
# Ubuntu 22/23
apt-get install -y \
    libcurl4-openssl-dev \
    openssl \
    ca-certificates \
    pkg-config

# CentOS 8/9
sudo yum install -y openssl-devel libcurl-devel
```